**Checking arguments before a tool does its work**

When Claude calls a Python function in an application on Google Cloud's Vertex AI, the function shouldn't proceed with a missing or invalid argument. A weather function should confirm that the location isn't empty before calling a weather API, and a date function should confirm that its format string isn't empty before formatting. The rule is to always verify that required parameters are present and valid. Among the best practices for Claude tool functions, this one is called "validate inputs".